Sending requests without a project is the Amazon Bedrock equivalent of using a Claude Platform workspace that doesn't have Enterprise Frontier Safeguards (EFS). A platform, meaning a company that serves Claude to its own end customers, leaves out the project ID and sends only the end customer's user profile ID. Omitting the project by mistake is a risk for customers who do use EFS, because a request that names no project can be served without EFS and with no error.